Reading logs from a Python automation, platform administrator Henrik sees that Claude delegated a job with `"mode": "plan"` in the call. He was about to treat that value as proof of what the delegated agent was allowed to do.

He can't rely on it. The call is to Claude Code's built-in `Agent` tool, which launches a new agent (a subagent), and its `mode` input is deprecated and ignored. The schema still lists `"acceptEdits"`, `"auto"`, `"bypassPermissions"`, `"default"`, `"dontAsk"` and `"plan"`, but none of these values sets anything. The subagent inheritance rules decide a subagent's permission mode.

The `team_name` input is deprecated and ignored too. Code built on the Python Agent SDK should draw no conclusions from either field, so Henrik drops both from his audit report.